A middle-school science teacher wants a clean drawing of a battery lighting an LED to hand out on paper, but her hand-drawn symbols are uneven and hard to read. Circuit Diagram Maker, a plugin listed in the Claude marketplace, addresses this need. According to its listing, a user describes a circuit and gets its diagram, for anything from a battery with an LED to an Arduino with sensors. Claude draws the parts, the values and the wires with the usual symbols, and the result is a file to print.

To use it, the teacher adds the plugin through the listing's "Add to Claude" link and describes her circuit in words, including the parts and their values. One warning matters before her students build anything from the handout: the listing states that "The drawing is not tested or checked for safety."